`isSynthetic: true` is the mark to put on relayed text in the SDK and `claude -p`. It became relevant in Claude Code 2.1.332 (November 25, 2026), which changed mid-turn messages, meaning those sent while a turn is under way, to count as the user's own. The change applied from Opus 4.8 on, in setups where feature flags aren't fetched, as on clouds or with telemetry off.

```
isSynthetic: true
```